**How should a Python `EnvironmentWorker` handle Ctrl-C and SIGTERM so changed memory files still get uploaded?**

Turn both signals into a cancellation of the worker's task. For a self-hosted Claude Managed Agents worker (beta), canceling the task gives it the chance to stop its in-flight work item and upload changed memory files before exiting, which is why you cancel rather than kill the process. With `asyncio`, `contextlib` and `signal` imported and `worker` holding your `EnvironmentWorker`, put this inside your async function:

```python
task = asyncio.create_task(worker.run())
loop = asyncio.get_running_loop()
for signum in (signal.SIGINT, signal.SIGTERM):
    loop.add_signal_handler(signum, task.cancel)
with contextlib.suppress(asyncio.CancelledError):
    await task
```

The `suppress` block swallows the `CancelledError` from the awaited task.